An agent that builds a Monte Carlo simulation of a clinical trial is told what to model, what counts as technical success, which indication and asset are involved, what the report is for, what decision is at stake and how many simulations to run. In the Clinical Trial Forecast skill (anthropics/life-sciences on GitHub), those seven details fill the template slots `{{target_description}}`, `{{success_definition}}`, `{{indication}}`, `{{asset}}`, `{{goal}}`, `{{decision}}` and `{{n_sims}}`. The template that carries them is the simulation brief, stored as `prompts/sim_brief.md` in the skill's folder.